A developer reports that Claude Code keeps refusing one command, and the administrator, Owen, wants to know which check is responsible: company policy, a permission rule, a hook, or auto mode.

If the machine runs Claude Code v2.1.307 through v2.1.311 and its session still sends `safety_event`, that OpenTelemetry event shows which check refused a tool call or required a permission prompt for it. The `category` attribute names the check, with values such as `"managed_policy"`, `"permission_rule"`, `"hook"`, or `"auto_mode_block"`. A `decision` of `"reject"` marks a call that didn't run. The other key attributes are `reason_code`, `rule_source`, `tool_name`, and `tool_use_id`.

Owen keeps two limits in mind: the event applies only to that version range, and some calls have no safety event at all.